When a person decides to accept the risk of not meeting a Security posture control, a second reviewer can check that decision if your security information and event management (SIEM) system raises an alert. Match stored Compliance API Activity Feed activities as below, adapting the generic syntax to your SIEM:

```sql
type == "org_security_control_attestation_updated"
AND status == "accepted_risk"
AND actor.type != "system_actor"
```

Automatic changes are filtered out through `actor.type`, and the acceptance itself is identified by the status value `accepted_risk`.